Tomasz, a freelance front-end developer, has finished a landing page for a bakery. It exists only as an HTML file so far, and he wants a measured picture of its accessibility before handing it over.

He can run `/audit`, a slash command in the Accessfy Accessibility Checker – WCAG 2.2 plugin from the Claude marketplace. The command accepts either a web page or an HTML file, which means the unpublished file qualifies. Accessfy checks it for WCAG 2.2 problems, and the scan is done at level AAA. Five things come back: the score, the gate level, the POUR principles, the standards and the findings, meaning the individual problems that were detected. Once the bakery's page is live, Tomasz can use `/audit` again on the web page itself.